`pack.mjs` in the html-plan plugin (GitHub repository anthropics/claude-plugins-community) fills in real code when it packs a plan. Blocks with `src=` and the excerpts behind call rows in `doc-calls` trees are read from the folder given by `--root`, or from git when `ref=` is set. Given several `--root` options, the script looks in each in order and then beside the page. A block like this one is filled that way:

```html
<doc-code src="server/src/mail/send.ts" lines="20-34" hl="27">
```